**Solo developer here, nothing company-managed on my machine. My deny rules and hooks beat whatever a Claude Code mod says, surely?**

That assumption is unsafe if your setup has no managed settings, no `managed-mcp.json` file, and no Team or Enterprise `/login` as the session's credential. Those are the conditions that load Claude Code's built-in guard by default.

Without them, a mod handling the `tool.check` event can approve a call your `PreToolUse` hook blocked, along with some calls that a deny rule refuses. Its approval can remove the prompt you'd get from an ask rule, from a `PreToolUse` hook, or from `permissions.blockReadsOutsideWorkingDirectories`. It can also skip your `--permission-prompt-tool` or Agent SDK `canUseTool` callback. A session on an API key or a long-lived `CLAUDE_CODE_OAUTH_TOKEN` doesn't count as using the login, even if one is stored.